**We run our Claude Managed Agents sessions in a self-hosted sandbox and have an MCP server that lives inside our network. Is there any way for the agent to use it as a tool?**

There is. When a Managed Agents (beta) session runs in a self-hosted sandbox, the environment worker can serve custom tools from that sandbox. Custom tools are the ones you define yourself: Claude emits a structured request, and your side performs the operation and returns the result. The tools the worker serves can include wrappers around an MCP server inside your network, so you can expose that server's operations to the agent as custom tools. This option is tied to sessions running in a self-hosted sandbox.